# How to find Claude Platform user profiles that have an open action

Anthropic can restrict or ban a user profile, the Claude Platform record that you create for one end customer. Each restriction or ban is called an enforcement action. These steps show how to detect open actions and notice when they change.

**1. Gather what you need.** Use the credentials of the organization that created the user profile, the same ones you created it with. To work on a particular profile, you also need the `uprof_` ID that you stored at creation time.

**2. Choose the call.** For a single end customer, retrieve the profile with `GET /v1/user_profiles/{id}`. To see every profile that has an open action, list your user profiles with both filters, `enforcement_status[]=restricted` and `enforcement_status[]=banned`.

**3. Page to the end.** A short page doesn't mean that the list is finished. A response can hold fewer profiles than `limit`, or none at all, while more pages remain. Keep requesting pages until `next_page` is `null`.

**4. Repeat on a schedule.** Anthropic sends no webhook events when an action opens or ends, so polling is the way to learn about changes. List your profiles at regular intervals, and compare each profile's `enforcement_status` (the one-value summary) and `enforcement_actions` (the list of open actions) with the values from the previous run.

**5. Interpret disappearances carefully.** A profile that was in the filtered list last time and is absent now has two possible explanations: it shows no open action anymore, or it was deleted. The filtered list alone doesn't say which one applies.